**Confirming the status and token count of a past call on Claude Platform on AWS**

When did a call run, on which model and workspace, with how many tokens, and with what status? On Claude Platform on AWS, a user with the Admin role can answer these questions in the Claude Console, though the text of the prompt and of the response isn't shown. The page bypasses IAM action checks because it sits outside the AWS gateway. Its name is **Logs**.